Staring at an empty file, Dmitri, a QA engineer, does not know what to put in it to define an autonomous helper for his Claude Code plugin, or how to make it start at the right moments. The agent-development skill in Anthropic's plugin-dev toolkit teaches the layout. An agent file consists of YAML frontmatter plus a system prompt. The frontmatter fields are `name`, `description`, `model`, `color` and `tools`. For Dmitri's second question the `description` field is the one to look at: the skill teaches a description format with `<example>` blocks, which is there for reliable triggering. He fills in the five fields, adds `<example>` blocks to the description, and writes the system prompt as the file's second part.